**I'm new to this. If Claude Haiku 5.5 won't answer something, does the API quietly pass the request to another model for me?**

No. Claude Haiku 5.5 has no server-side fallback. It runs safety classifiers that can decline a request, and when that happens your own code has to deal with it.

The signal is the response's `stop_reason` field, which reports why the model stopped. A declined request shows this value:

```json
"stop_reason": "refusal"
```

Add a branch for `refusal` wherever you process Messages API responses, and decide there what your application does next. Handling it is a migration step from every earlier Haiku model, Claude Haiku 4.5 included.